**My audit compares the Claude Console's Workspaces page with Admin API List Workspaces output, and the API is always one row short. Bug?**

Most likely the missing row is the default workspace, which every organization has. It has a `wrkspc_` ID like any other workspace, but List Workspaces omits it unless you pass `include_default=true`. The Claude Console behaves differently: the **ID** column at `platform.claude.com/settings/workspaces` shows every workspace's ID, and the page lists the default workspace as well. Add `include_default=true` to your API request so that the default workspace appears on both sides of the comparison, or copy its ID straight from the Console if that single value is all you need.